**Q: I'm new to this. If my Claude API agent has clearing, compaction and memory all switched on, won't they fight each other? Which one does what?**

Each activates for its own reason. The Claude Cookbook's demo from March 20, 2026 showed this with a research agent reading eight files in two batches. The first batch stayed below both triggers, so neither edit fired until the second batch pushed context past about 330K tokens. Tool-result clearing then dropped the earliest file reads, and compaction replaced what remained with a summary of about 2,839 tokens. The memory tool, which is persistent external storage, was in use throughout: the agent checked `/memories` at the start and saved notes for future sessions. The demo enabled the two edits through the betas `context-management-2025-06-27` and `compact-2026-01-12`.